A retry loop at a real estate agency has resent the same request twenty times. The developer is linking an Amazon S3 bucket to the workspace of a listing-description tool, and each response holds one failed check named `transcripts_support`.

More attempts won't change the result. The Claude Admin API's attach request for External Storage (customer-owned storage in the Enterprise Frontier Safeguards beta) returns this 400 error when it refuses the bucket in `transcripts_storage`. Its `error.details.error_code` is `storage_verification_failed`, and `error.details.failed_checks` contains a single object whose `check` is `transcripts_support`.

The right response depends on the cloud:

- **Amazon S3:** sending the request again doesn't help. The object's `message` says why.
- **Google Cloud Storage:** do what the object's `message` says, then send the request again.

With an S3 bucket, he should end the loop and read the `message`.